**New to this. What do I type to get the Claude Financial Data Analyst code onto my machine?**

The README for Anthropic's Claude Financial Data Analyst quickstart starts installation by cloning the repository and moving into the project's folder:

```bash
git clone https://github.com/anthropics/anthropic-quickstarts.git
cd anthropic-quickstarts/financial-data-analyst
```

Note that the clone URL in these instructions uses the name `anthropic-quickstarts`, so that is the directory you enter, followed by the `financial-data-analyst` subfolder. Next, install the dependencies from there:

```bash
npm install
```

Have Node.js 20 or later installed beforehand, since the app requires it. Two steps remain after these: creating a `.env.local` file with your Claude API key and starting the development server.